**Q: When do I have to commit to an egress mode for self-hosted Claude Managed Agents on Kubernetes? It looks like a one-line YAML change.**

Decide before you run real sessions. The edit to `egress.mode` in `cma-values.yaml` is small, but a change to or from `closed` or `gateway` makes existing sandboxes stop working. Replacing those sandboxes deletes their `/workspace` files.

You can begin in `gateway` mode, where sandboxes reach the hosts you list through the egress gateway. If the sandboxes aren't installed yet, follow the steps for turning on the gateway on Kubernetes, and in their last `helm` command replace `upgrade` with `install`.